**Q: I'm a grad student trying out the scientific-problem-selection skill from Anthropic's Bio-Research plugin. My project uses CRISPR for deep mutational scanning, so I assume that counts as a technology advance in the Intuition Pumps framework?**

It counts as Logic, in fact. The skill's Intuition Pumps framework, its scheme for generating research ideas, splits the Perturbation pillar into two dimensions. Perturbation Logic means novel ways to manipulate biological systems, and using CRISPR for deep mutational scanning is the very example given for it. Perturbation Technology means new tools for manipulation, with developing base editors and creating whole-genome CRISPR libraries as its examples. CRISPR turns up on both sides, so the test is whether you are finding a new way to manipulate a system or building a new tool.